Omar, a backend developer at a travel agency, has a Compliance API key and a file to remove, but he is stuck on where the key goes. He saw `x-api-key` listed among the headers and assumed that every request had to include it.

For the Delete file endpoint of the Claude API's Compliance API, `x-api-key` is optional. The documented example request omits it and authenticates with a bearer token, while also sending the version header:

```bash
curl https://api.anthropic.com/v1/compliance/apps/chats/files/$CLAUDE_FILE_ID \
    -X DELETE \
    -H 'anthropic-version: 2026-10-21' \
    -H "Authorization: Bearer $ANTHROPIC_COMPLIANCE_API_KEY"
```

Omar can follow that pattern: `Authorization: Bearer $ANTHROPIC_COMPLIANCE_API_KEY` carries the key, and `anthropic-version: 2026-10-21` states the version. He should try it on an expendable file, because a successful call deletes permanently and cannot be undone.